An administrator managing how Claude Desktop on 3P updates itself looks under Telemetry & updates, where each update setting can also be used from the Admin Console. Blocking auto-updates is `disableAutoUpdates`, and picking the release channel is `releaseChannel`. Checking for updates on releases.claude.com is `updateViaUpdatesHost`. Restarting to apply installed updates is `installedUpdateEnforcementEnabled`, and the installed-update enforcement window is `installedUpdateEnforcementHours`. The auto-update enforcement window is `autoUpdaterEnforcementHours`, while the auto-update hold while Claude is in front is `autoUpdaterIdleRestartHours`.